**My REVIEW.md has maybe five links, none pointing at files in this PR, and Code Review still skipped it. Why?**

Look for a malformed Markdown link. Claude Code's Code Review skips a `REVIEW.md` (a file of review instructions for the repository) when it contains a link the review can't parse. The **Claude Code Review** check run reports this with the same wording it uses for other link problems: "they link to a file this pull request modifies, or carry more links than the review checks".

Correct the broken link or remove it. If the skipped file is the root `REVIEW.md`, go through the files it includes as well, and check them for malformed links, more than 64 links, or links to changed files.